**Built-in and custom RBAC Roles compared**

When the `anthropic_beta_rbac_role` data source of the Anthropic Terraform provider (public beta) reads an RBAC Role, its `source` attribute reports whether that role is built-in or custom. It does so through two nested read-only attributes, `built_in` and `custom`, which differ in who controls the role.

| | `source.built_in` | `source.custom` |
|---|---|---|
| Administrators can change the role | No | Yes |
| Administrators can delete the role | No | Yes |

A built-in role is provisioned by Anthropic, and the organization's administrators can neither alter nor remove it. A custom role is open to both change and deletion by those administrators.

Naming carries an extra meaning for built-in roles. The `display_name` attribute is the name of the RBAC Role, and when the role is built-in, it is Anthropic's name for the access that the role grants. Anthropic may change this name. Anything that has to point at a role over time should store the role's `id` instead.

These two kinds should not be treated as a complete list. The provider's documentation warns: "More values of `type` may be added, so do not treat every role that is not `built_in` as `custom`." Knowing that a role is not built-in is not enough to conclude that administrators can change or delete it.